**A couple of my Code sessions just vanished from the list in Claude Desktop. I didn't delete anything! Are they gone for good?**

Try "Find missing sessions" before you give up on them. It is on the page that lists all your Code sessions, and it brings back sessions that disappeared from that list. Claude Desktop added it in v19.39161.1, released on December 17, 2026, so you need that feature's version or a newer one to see it.

Note its scope: it recovers sessions on the computer where you use it. If you work on both a laptop and a desktop, run it on the machine that has the missing sessions.